Usage figures for a food truck ordering bot show the same pattern all day: each Claude Messages API call pays to store the prompt, and none ever reads it back. The prompt has the menu and instructions in blocks 1 through 5, then block 6 with the current time and the customer's message.

With Claude prompt caching, a common cause is a breakpoint on content that changes per request, and this bot sets `cache_control` on block 6. The first request writes an entry whose hash includes the timestamp. On the second, the timestamp differs, so the hash at block 6 differs. The lookback then checks blocks 5, 4, 3, 2 and 1, but no entry was ever written at those positions, since writes occur only at breakpoints.

Moving `cache_control` to block 5, the last unchanging block, lets subsequent requests read the cached prefix.